# How to publish a Sign in with Claude app for review

Publishing opens your Sign in with Claude OAuth app (beta) to any Claude user once Anthropic approves it. These steps describe the standard path in the Claude Console. Linked billing apps, organization-only apps, and invoiced organizations differ, and with an EU default workspace the Console can't send a review, so you contact Anthropic support.

## Prepare

1. Set the app's homepage, either on the **Appearance** tab or in the **Prove your domain** step of the checklist on the app's page. Use a domain of your own, since a hosting service's shared domain doesn't qualify.
2. Confirm that you can edit that domain's DNS records. This isn't needed if your organization has proven the domain already.
3. Fetch the DNS record early from that same checklist step, because a DNS change can need up to 48 hours to take effect.
4. For a confidential client, the type whose back end authenticates the app, finish setting up client authentication.
5. Switch to your organization's default workspace. Reviews can't be sent from any other.

## Submit

1. Save pending edits on every tab. The Console won't let you publish while changes are unsaved.
2. On the app's page, click **Submit for review**.
3. If **Prove your domain** appears, add the TXT record it supplies wherever you manage DNS and click **Check**. Once the domain reads **Proven**, click **Continue**.
4. If **Include your connectors** appears, decide whether to include any, after reading how connectors are submitted with an app's review.
5. Select the checkbox that accepts terms, if the dialog box shows one.
6. Click **Submit for review** in the dialog box to send the app.